To declare a memory in Terraform, a configuration has to supply three strings: the text (`content`), the ID of the memory store to create it in (`memory_store_id`) and its location in that store (`path`). Extra `anthropic-beta` header values (`betas`) and a condition for updates (`precondition`) can be added but may be left out. This is the argument list of `anthropic_beta_bedrock_memory`, a resource of the Anthropic Terraform provider.